While validating role data for a support center, integration developer Sam allowed only two action values on connector rows, `use` and `always_allow`. The validator now rejects a row whose action is `grant`, and Sam suspects bad data.

The row is valid. The Claude API's List RBAC Role Permissions endpoint, part of the RBAC Roles API for Claude Enterprise organizations only, pairs each kind of resource with its own actions. A `connector_tool` resource names one tool of a connector through `connector_id` and `tool_name`, and its grant carries a tool-access action, `use` or `always_allow`. A `connector_scope` resource names an OAuth scope through `connector_id` and `scope`, and its grant carries the scope action `grant`, meaning that the role may receive the named scope when tokens are minted for the connector.

Sam makes the validator check `action` against `resource.type`.